Both `stream.text` and `stream.accumulated_message` can be called on the same stream object in the Anthropic Ruby SDK. The first prints the Claude API reply in pieces, and the second then returns the message with final usage such as `usage.output_tokens`. The text loop has to come first, because a consumed stream gives `stream.text` nothing to yield.

```ruby
stream = client.messages.stream(
  model: :"claude-opus-5-6",
  max_tokens: 64000,
  messages: [{ role: "user", content: "Draft a short product blurb" }]
)

stream.text.each { |text| print(text) }
puts stream.accumulated_message.usage.output_tokens
```